**My state machine treats "idle before running" as an illegal transition for workflow runs, and it just threw. Can that order really happen?**

It can. For a workflow run in Claude Managed Agents (beta), meaning one execution of a program the agent wrote to run other agents, idle simply means paused. If the session's budget has already been reached when the agent starts the run, the run begins idle, and `workflow_run.status_idle` might be sent ahead of any `workflow_run.status_running`. Allow idle as a starting state.

Getting such a run moving takes a budget change: raise the session's budget or remove it. There is one exception. When an interrupt also paused the run, changing the budget doesn't make it run again.